**Comparing the attribute shapes in `anthropic_workspaces` items**

Every entry in the `items` list of the `anthropic_workspaces` data source, part of the Anthropic Terraform provider, describes one Workspace through ten read-only attributes. They come in three shapes.

*Strings.* Eight attributes are plain Strings: `archived_at`, `compartment_id`, `created_at`, `display_color`, `external_key_id`, `id`, `name` and `user_profile_id`. The last of these is null when no user profile is attached to the Workspace, and otherwise holds that profile's ID. Where a Workspace has a user profile, each inference request sent through it must name the profile.

*A map.* `tags` is a Map of String. Users define its keys and values, which are all strings, under one restriction: a key may not begin with `anthropic`.

*A nested object.* `data_residency` groups three read-only attributes of its own. Two concern inference and one concerns storage.

- `allowed_inference_geos` is a List of String of permitted inference geo values. The API value "unrestricted" means that all geos are allowed, and in Terraform it appears as the one-element list `["unrestricted"]`.
- `default_inference_geo` is a String applied when requests omit the parameter. Its available values are "global" and "us".
- `workspace_geo` is a String naming the geographic region where workspace data is stored. Its only available value is "us", and it cannot change after the Workspace is created.

The value "global" is therefore available for the default inference geo but not for the storage region.